**Unit tests for a Managed Agents refusal check**

*What cases should my tests cover for spotting a declined turn in Managed Agents? I keep second-guessing which field is authoritative.*

Neither field is sufficient alone. On the `session.status_idle` event, a turn is refused (stopped by a safety classifier) if `stop_reason.type` or `stop_details.type` is `"refusal"`. In Python, with the event parsed into a dict:

```python
def is_refused(event: dict) -> bool:
    details = event["stop_details"]
    return event["stop_reason"]["type"] == "refusal" or (
        details is not None and details["type"] == "refusal"
    )
```

Test a refusal whose `stop_reason.type` is `"end_turn"` while `stop_details.type` says `"refusal"`, and another whose `stop_reason.type` is `"refusal"` while `stop_details` is `null`. Refused turns can take either form. Managed Agents refusals are in beta on the Claude API and Claude Platform on AWS.